Lucía, an amateur historian, asked Claude to analyze why her town's textile mill closed. The dates and names check out, yet she wants to know whether the argument itself holds up.

Checking facts won't settle that. What she needs is Process Discernment, which the AI Fluency framework defines as assessing how an AI approached a task. Claude Academy's AI Fluency Framework Foundations course suggests three questions for applying it to Claude's explanations: does Claude follow logical reasoning, are there gaps in its analysis or thinking process, and does it make appropriate connections between concepts?

Lucía traces the analysis step by step to see whether each claim follows from the one before. She notes causes she knows about that were skipped, and she tests whether the links Claude drew between trade, labor and technology make sense.